**Fewer outage warnings and model names in audit rows**

A client that disconnected before its reply began stopped producing a log warning on December 1, 2026, and an outage of Postgres or an upstream started producing fewer of them. From the same date, certain refused requests recorded the model in their audit rows. All three changes applied to the Claude apps gateway's logging and shipped in Claude Code version 2.1.334.